The return value of `run_bash`, the local and unsandboxed shell runner in Anthropic's Python orchestration mode example for the Claude API (`claude-opus-5-6`), is a tuple `(output, is_error)`. A timeout yields "command timed out after 60s" with `is_error` True. A nonzero exit also sets True and prefixes the text with "(exit code N)". Empty output is replaced by "(no output)", and output that was cut gains the note "(truncated at 8000 chars)".

```python
if proc.returncode != 0:
    output = f"(exit code {proc.returncode})\n{output}"
return output, proc.returncode != 0
```